Create, update, and replace-secret are the requests that encrypt organization webhook values (Claude API, beta) with the default workspace's customer-managed encryption key, once that key is in effect. Creating an endpoint covers all three eligible values: `name`, `description`, and the signing secret. On an existing endpoint, any update covers `name` and `description`, whichever field it changes. Replacing the secret covers the signing secret.